Ravi's invoicing panel in Claude counts down five seconds after a draft is saved and then tries to open the payment page. The payment site is on his Connectors Directory connector's **Allowed link URIs** list, yet users are still asked to confirm.

The timer is the problem. Claude bypasses the **Open external link** modal only when an MCP App's `ui/open-link` request follows a real user gesture in the app, such as a button click. A request sent programmatically, on a timer, or after the browser's activation window has expired gets no bypass. The reason is that the browser requires a gesture before it opens a new tab, and in those cases the user's confirmation click in the modal supplies it. Ravi should drop the countdown, show a "Go to payment" button, and send the request promptly when it is clicked.